**What a customer-managed key encrypts on Claude Platform**

Customer-managed encryption keys (CMEK) let an organization on Claude Platform encrypt stored data with its own key in place of Anthropic's. The coverage described here is specific to Claude Platform, and Claude Enterprise has its own coverage list.

The core of an API workload falls under the customer's key. That includes message content and the configuration for MCP and for tools. Files and attachments are covered by either route: sent inline with a request, or uploaded with the Files API. The Batch API and the Skills API are included too, for the data they store at rest.

Tools receive the same treatment. Data stored at rest by any of the following is encrypted with the customer's key:

- web search and web fetch
- code execution, bash, and text editor
- MCP connector (beta)
- structured outputs
- advisor tool (beta)
- computer use and browser use
- context management (beta)

Backups and snapshots inherit the key.

Three boundaries limit this coverage. Data written before the customer's key takes effect stays encrypted with Anthropic's key. So does data that isn't at rest, and so does data with a time to live (TTL) shorter than 24 hours, for which cache is the standard example. A file uploaded with the Files API before the key took effect is therefore under Anthropic's key, while a file uploaded afterward is under the customer's.